After finishing Anthropic's Agent SDK workshop, a sales operations engineer named Ingrid shows her prototype to her manager, who notices that all the account data is made up. He asks how much must be rewritten before it reads from their real CRM.

The agent code stays as it is. In the Agent SDK for Python, tools are defined with the `@tool` decorator, and the `@tool` contract is the same whether the tool returns mock data or calls a live service. Going to production means swapping the mock implementation for a real API call.

The workshop uses mock data for two reasons. It teaches SDK patterns rather than integrations, and real APIs would turn half the session into getting credentials for systems like Salesforce or Jira working. Real APIs also flake, rate-limit and change, so a session that relied on them would depend on third-party uptime.